A null metric in the pulse day record, the daily per-site row written by `morning-plant-pulse` in Anthropic's claude-for-manufacturing plugin, has a fixed display rule. The reader shows a gap in the chart and a blank in the table, labelled "not computed" with the reason taken from `gaps`, the record's list of missing, stale or partial inputs. It is never shown as 0 and never as 1.0. A sample record pairs the two fields this way:

```yaml
gaps: ["downtime export did not land; availability, OEE and downtime not computed"]
oee: null
```